**Mirroring user deletions from Google Sheets or Outlook is not possible**

An integration that wants to flag conversations a Claude Enterprise user has deleted finds nothing to read when the conversation came from the Claude add-in for Google Sheets, Docs, or Slides, or from Claude for Microsoft 365. The removal never leaves the client, so the Compliance API goes on listing the local session unchanged. Only retention eventually takes it off the list. The field such an integration would look for, `deleted_at`, is not part of local session objects.